`skipAuth` tells the TypeScript `AnthropicGoogleCloud` client from `@anthropic-ai/google-cloud-sdk`, the SDK for Claude Models on Google Cloud (Anthropic managed), to skip the Google bearer token. It is meant for a gateway or proxy that authenticates upstream on the caller's behalf. The option has no environment variable. In the example an explicit `baseURL` is given, so no `workspaceId` is needed.

```ts
const client = new AnthropicGoogleCloud({
  baseURL: 'https://my-proxy.example.com',
  skipAuth: true,
});
```